As a vector index grows, holding every embedding value as a 32-bit float becomes a larger expense. Keeping each value as an 8-bit integer brings storage, memory, and costs down to one quarter, and keeping it as a single bit brings them down to one thirty-second. This conversion from high to low precision is called quantization. On the Voyage AI embedding models that support it, a developer requests it by naming the output data type in `output_dtype`; support should be checked per model before relying on it.